The `anthropics/financial-services` repository from Anthropic offers ten Claude Managed Agent templates: `pitch-agent`, `market-researcher`, `earnings-reviewer`, `meeting-prep-agent`, `model-builder`, `gl-reconciler`, `kyc-screener`, `valuation-reviewer`, `month-end-closer` and `statement-auditor`. All ten follow the same layout. A template has three leaf workers, meaning subagents that its orchestrating agent calls, and exactly one of those three holds the `Write` tool. In `pitch-agent`, for example, researcher and modeler lack `Write`, and deck-writer has it.